**MCP conversion helpers in the Anthropic Python SDK**

Conversion helpers for MCP were added to the Anthropic Python SDK in version 0.84.0, released on 2026-02-25. MCP is the Model Context Protocol, an open standard, and the helpers cover three kinds of MCP objects: tools, prompts, and resources. They shipped as part of the SDK's helpers. A Python project on a version below 0.84.0 does not have these conversion helpers.